The `/claude-for-msft-365-install:setup` wizard, part of the claude-for-msft-365-install plugin in Anthropic's `anthropics/financial-services` repository, configures the Claude Office add-in to call an organization's own cloud. Before deployment, it instructs Claude to write the verified model name to the setup log at `~/Desktop/claude-for-msft-365-install-setup.md` and to hold off until the model is confirmed reachable. The proof depends on the admin's path. An LLM gateway must return HTTP 200 to a 1-token probe request. Vertex AI must show the model as "Enabled" in Model Garden. On Bedrock, a test prompt sent 15 minutes after the first must still get a reply.